# Troubleshooting: a repository is missing from a Claude project

**Applies to:** Projects in Claude Code (public beta on Pro, Max, Ultra, Team, and Enterprise plans), where Claude coordinates related tasks as parallel threads from one conversation.

**Symptom:** You can't find or use a GitHub repository in the **New project** dialog or in **Project settings > Environment**.

**Read the on-screen message first.** When part of the GitHub setup is unfinished, both the **New project** dialog and the project page state which step is missing and link to the place where you complete it. Follow the link, finish the step, and click **Check again** if the dialog shows that button.

**Cause: the organization enforces SAML SSO.** Private repositories from such an organization are hidden from both lists until you do two things in order. Sign in to the organization with SSO on GitHub, and then reconnect GitHub to Claude. The SSO sign-in alone is not enough.

**Cause: the install is waiting on an organization owner.** The Claude GitHub App is what gives Claude access to a repository. On a repository owned by a GitHub organization, nobody but an organization owner can complete its installation. If you aren't one, your attempt produced an install request that GitHub sent to the owner, and the project can use the repository only after that request is approved.

**Cause: the app is installed but wasn't granted this repository.** If the repository is still absent after the named step is finished, open the Claude GitHub App's installation on GitHub. For a personal account, that page is github.com/settings/installations. Check that the repository is listed under **Repository access**.